First get a measurement, then try to change what it reports. For a Claude-powered app, the measurement comes from eval-building, which supplies a way to score the app's behavior. A team that already has that eval and now wants a better number is ready for the following stage. That stage repeats eval runs and code changes against the fixed eval, and it goes by the name eval hill-climbing (`/claude-api hillclimb`).